Nine categories make up the checklist Claude runs against a messy sheet. Some concern how values are written: whitespace, casing, dates, encoding and numbers held as text. The rest are duplicates, blanks, mixed types and errors. The checklist belongs to the detection step of clean-data-xls, the data-cleaning skill that Anthropic includes in the anthropics/financial-services GitHub repository within its financial-analysis plugin.